**Huge uploads in, sprawling answers out**

A review tool built on the Claude API accepts text of any length from users and often returns more prose than anyone needs. These are two separate cost problems. For the replies, show the model an example of the shape you want, add a stop-sequence sentinel so it can exit early, and treat `max_tokens` as the backstop behind both. For the submissions, measure their size before accepting them; the lever that does this is token counting, used as an ingestion gate.